**How to get started with the Twelve Data connector for Claude**

Twelve Data is a financial market data connector in the Claude marketplace, where its listing carries an "Add to Claude" link.

**Get an API key.** A free key is available at twelvedata.com.

**Decide whether a paid plan is needed.** Paid plans unlock higher rate limits, real-time data and premium datasets. Those premium datasets include extended fundamentals and global exchange coverage.

**Ask in ordinary language.** Knowledge of the API is not required. After you describe what you want in plain English, the connector picks the right endpoint by itself, assembles the parameters and hands back clean results.

**Find instruments.** The connector can search for instruments and filter them by exchange, by type or by country. A request might name one country and ask only for ETFs (exchange-traded funds).

**Follow upcoming and recent events.** It can monitor earnings calendars, IPO (initial public offering) calendars, dividends, splits and market movers. For instance, you could ask what is on the earnings calendar, then ask about a company's dividends.

**Recognize the supporting tools.** Besides its price and company tools, the connector has three tools for funds and reference data, named `get_etf_data`, `get_mutual_fund_data` and `get_reference_data`. Two further tools are called `auth_status` and `get_api_usage`.